**Users send us photos of menus and street signs while traveling. Can Claude cope with both the picture and the foreign language?**

*I assumed I'd have to pick the biggest model for anything visual.*

Both halves of that job are areas where current Claude models excel: image processing and multilingual tasks. Neither capability is limited to one model. Claude Fable 5.2, Claude Opus 5.6, Claude Sonnet 5.6 and Claude Haiku 5.5 all support text and image input and all have multilingual capabilities.

The output is text, which suits a reply that explains what the photo says. With those needs covered across the lineup, you can choose on other grounds. Claude Haiku 5.5 has the fastest comparative latency, and Claude Sonnet 5.6 is described as the best combination of speed and intelligence.